After a leaked config file, an engineer at a music lesson scheduling app needs to swap the secret that signs Anthropic's event notifications. With her personal key she can see the registered URL, yet the swap is denied.

Her organization role explains it. For organization webhooks (beta on the Claude API), the role of the account limits requests made with a personal key, a service account key, or an `org:admin` token that isn't scoped to a non-default workspace:

| Request | Role needed |
| --- | --- |
| List or get webhook endpoints | `developer` or `admin` |
| Create, update, or delete endpoints | `admin` |
| Replace a signing secret | `admin` |

A `developer` can look but can't change anything. She needs someone with the `admin` role to replace the signing secret, or an Admin API key, which can make every endpoint management request.